**Ending one agent's work without halting the rest**

Sometimes a single agent among several in a Claude Code workflow should quit while its peers carry on. Claude itself can do this: it halts that one running agent and leaves the remaining agents of the same workflow going. This per-agent stop for workflows was among the additions in the November 30, 2026 release of Claude Code, version 2.1.333.